The gotchas file of the proposal-builder skill in Anthropic's Small Business plugin tells Claude not to estimate a quantity such as square footage from a photo that lacks a reference object for scale. It states: "Photos establish make, model, condition, and access. They do not establish size." The file warns that a square-footage guess 30% low turns a profitable job into a loss the owner cannot renegotiate. Claude should offer two options instead: the owner supplies the number, or Claude prices per unit and adds a line that adjusts on field verification.